Code reviewer and Spend analyzer are agent ideas in the Agent SDK workshop (anthropics/agent-sdk-workshop) that each need a new tool beyond the existing library. For Code reviewer, the missing tool is `get_pr_diff`, which works through the GitHub API. For Spend analyzer, it is `get_cloud_costs`, which draws on AWS Cost Explorer or GCP Billing. Neither tool is in the library yet.